**Recognizing a successful user profile deletion**

When a user profile deletion succeeds in the Claude API, the status code is 200 and the JSON body names the profile. The sample body below, from the beta endpoint `DELETE /v1/user_profiles/{user_profile_id}` (Delete User Profile), shows three fields:

```json
{
  "id": "uprof_011CZkZCu8hGbp5mYRQgUmz9",
  "type": "user_profile_deleted",
  "user_profile_id": "uprof_011CZkZCu8hGbp5mYRQgUmz9"
}
```

Here the identical `uprof_...` value fills both `id` and `user_profile_id`. The field that labels the response as a deletion is `type`, and it reads `user_profile_deleted`.